**Plan review: comments on a draft Claude Enterprise rollout**

Draft order under review: access, spend, structure, go-live, visibility.

**Comment 1: structure is too late.** A Claude Enterprise rollout consists of five connected decisions: Structure & Identity, Access, Governance, Spend and Visibility. Structure defines the groups, the other decisions attach their settings to those groups, and Visibility reads across everything. Structure therefore goes first.

**Comment 2: governance is missing.** The draft needs a posture for what members build. Pluto, the example company in Claude Academy's deployment course, uses "open build, reviewed spread" for most groups: members build freely and share inside their group, with a reviewer for anything that goes beyond it. Pluto's regulated function, Payments & Trust, is approve-first, which keeps its customizations from becoming a security escalation.

**Comment 3: explain how caps are sized.** Spend caps sized to typical usage keep members working instead of paused, so they don't throttle adoption. Include a monthly review that moves the settings, not just the caps, when spend climbs.

**Comment 4: visibility belongs before go-live.** Pluto has the record on before members are in, so a Payments & Trust question is met with evidence instead of an escalation. Its setup sends the Compliance API into the existing security review, sends telemetry to the observability stack, and reads adoption group by group.

**Requested order:** structure, access, governance, spend, visibility on, then go-live by group. Each step needs an owner and a start date.